**Teaching Claude a Slack channel's tone and format**

To change how Claude formats replies, what tone it takes, or when it responds in a channel, tell it so and ask it to remember. Any member of the channel can do this, for example with `@Claude remember for this channel: always format reports as a table, and ask before posting anything longer than a screen.` Claude Tag stores the preference as channel memory. Other channels aren't affected, with one exception: a workspace note that Claude saves from a public channel reaches the entire workspace.